`ant beta:sessions create` (CLI), `POST /v1/sessions` (curl), and `client.beta.sessions.create(...)` (Python) all create a session in Claude Managed Agents (beta). They correspond to `async with ClaudeSDKClient(...)` and `query(...)` in the Claude Agent SDK. In a ported weather assistant, the creation call names the agent and the environment, and the prompt follows as an event:

```python
client.beta.sessions.events.send(
    session.id,
    events=[
        {
            "type": "user.message",
            "content": [{"type": "text", "text": "What's the weather in Tokyo?"}],
        }
    ],
)
```